`bearerTokenType`, an enum in the `inferenceIdpOidc` object of Claude Desktop on third-party (3P) (since version 2.7032.0), selects which token the app sends as the bearer. The default, `id_token`, has `clientId` as its audience (`aud`). The other value, `access_token`, is for a gateway, proxy, or server that validates as an OAuth resource server, and that gateway, proxy, or server must be the token's audience. With Entra ID the scopes decide the audience, so add its API scope to `scopes`, such as `api://<server-app-id>/.default`.